The diagnostics subagent in the support-desk example of anthropics/single-agent-loop-kit received the verdict `as-tool`, meaning it is called as a tool, in the single loop plan audited 2026-10-09. It reads a 900-line device log and hands back five sentences, and the main agent has no use for the full log. Confidence was only medium, because just 7 of the 900 lines matter (5 ERR, 2 WARN). If `fetch_device_logs` could filter by level, the read would drop to a few hundred tokens and `fold` with a better tool would be the better plan. The plan left that question to the owner.